To store a durable fact, an AI agent calls `remember`. To get a synthesized answer from hybrid search, it calls `recall`, while a ranked hybrid lookup of records comes from `search`. Inspecting specific memories is the job of `get_memory`. These four tools belong to the small, composable toolset that Vertiso Memory, a plugin in the Claude marketplace, exposes over the MCP protocol.